# Tracing a late system message through the OpenAI SDK compatibility layer

OpenAI's chat format lets system and developer messages sit anywhere in a conversation. This Python example sends such a conversation to Claude Opus 5.6 using the official OpenAI SDK and Anthropic's compatibility layer for the Claude API:

```python
import os

from openai import OpenAI

client = OpenAI(
    api_key=os.environ.get("ANTHROPIC_API_KEY"),
    base_url="https://api.anthropic.com/v1/",
)

response = client.chat.completions.create(
    model="claude-opus-5-6",
    messages=[
        {"role": "system", "content": "You are a helpful assistant."},
        {"role": "user", "content": "Who are you?"},
        {"role": "system", "content": "Reply in one sentence."},
    ],
)

print(response.choices[0].message.content)
```

The client takes a Developer API key and the Claude API base URL, `client.chat.completions.create` sends the request, and the reply text comes back in `response.choices[0].message.content`.

The third message does not stay in third place. The layer hoists every system and developer message, meaning it lifts them out of the conversation regardless of position, and concatenates them into the Claude API's top-level `system` field. A single newline separates them, so the field holds:

```text
You are a helpful assistant.
Reply in one sentence.
```

Claude receives both instructions ahead of the user's question. When an instruction has to take its place partway through a conversation, use mid-conversation system messages in the native Claude API.

Suppose the first system message later grows into a long reference text that is sent with every call. Caching it is not possible here, because the compatibility layer has no prompt caching support. That requirement, too, means calling the native Claude API.